**Q: I came across something called Flint in the Claude plugin marketplace. What is it for?**

Flint is a plugin for building and managing websites through natural conversation. It is listed in the Claude plugin marketplace and works with Flint's AI website builder. You describe what you want in plain language, and Flint handles both the design and the implementation.

A request to the Flint plugin reads like an ordinary sentence. One example from its marketplace listing is:

```
Add a contact form with name, email, and message fields
```

That sentence names the outcome and the fields, and the work of designing the form and putting it on the site falls to Flint's builder.